During training, new hires at a call center were kept from a refund-handling add-on for Claude by a rule on their trainee group. Training policy has changed, and the developer wants trainees treated like everyone else without hard-coding the company-wide value.

That rule is a group installation setting on an organization-owned plugin, and the Plugins API for Claude Enterprise organizations can remove it. The group's `rbac_group_` ID goes in the `{target}` position, with an Enterprise Admin API key holding `write:plugins`:

```
DELETE /v1/organizations/plugins/plugin_01Hq3vX8kZcN2mB7pR4tY9wL/installation_settings/rbac_group_01F3xQqQzXyWvUtSrQpOnMlK
```

Trainees then fall back to the organization-wide value, or to the setting of another group they belong to. A trainee who is also in a group with its own setting may therefore not land on the company-wide value. When the group has no setting of its own on that plugin, the request returns `404`.